An events coordinator for a furniture maker gathers prospects in several ways. There is a scannable code on the trade fair booth, a link handed out at a product demonstration, and a form at the showroom. He wants one way to put questions to all of it.

Pocket Capture covers this kind of field lead capture: QR codes, links and forms used at events, booths and sites. Its connector for Claude, listed in the Claude marketplace as Mojo — Pocket Capture, turns that capture operation into something he can, in the listing's words, "just *ask about*". He connects it and then phrases his questions in plain language. The booth code, the demonstration link and the showroom form all match the capture methods and locations that the listing names.